Stale prose, meaning sentences that keep mentioning replaced names, numbers or context after a lesson has been revised, is the most common consistency failure according to Anthropic's `k12-lesson-plan-creation` skill. To remove it, Claude must go back through all the documents whenever a context, number or task changes and fix each leftover mention until none remains. Step 5d of the skill calls this procedure the consistency sweep.